**Just the numbers, please: how many models per Microsoft Foundry hosting option can think between tool calls?**

For interleaved thinking on the Messages API, the counts are:

| Hosting option | Available | Beta |
| --- | --- | --- |
| Microsoft Foundry (hosted on Anthropic) | 17 | 2 |
| Microsoft Foundry (hosted on Azure) | 7 | 1 |

The two beta models under Anthropic hosting are Claude Opus 4.5 and Claude Haiku 4.5, while Azure hosting has Claude Haiku 4.5 alone in beta. Beta models interleave only with the deprecated extended thinking plus the `interleaved-thinking-2025-05-14` header. Support depends on the hosting option, so confirm which one your deployment uses before you choose a model.